**Q: I want to detect when Claude declines a request in my Python Agent SDK app. I figured `terminal_reason` on the `ResultError` would tell me. Right?**

That field won't identify it. For a declined response, `terminal_reason` can read `"completed"` or `"api_error"`, and `subtype` is usually `"success"`. The marker is `stop_reason`, which has the value `"refusal"`. Read it from `data`, the raw result message payload on the exception, and check it before `terminal_reason` and `subtype`.

```python
# inside an async function
try:
    async for message in query(prompt="Create a Python web server"):
        print(message)
except ResultError as e:
    if e.data.get("stop_reason") == "refusal":
        print("The response was declined")
```

`ResultError`, the exception raised when a run ends with an error result message, requires Python Agent SDK (`claude-agent-sdk`) 0.2.140 or later.